**I ran `nc` from a sandbox pod to test egress before upgrading self-hosted Claude Managed Agents on Kubernetes, and all I got was an exit code. Did the test break?**

No. An exit code alone is how `kubectl` reports a blocked address. Before upgrading in `closed` or `gateway` egress mode, repeat this for every address and port that the sandbox startup checks test in your mode, such as `1.1.1.1` on ports 53, 80, and 443. Use a running sandbox pod in which no session has run a command:

```bash
kubectl -n cma exec <pod-name> -c worker -- nc -z -w 3 <address> <port> && echo reachable
```

If it prints `reachable`, the startup check would fail, and a sandbox that fails it doesn't start. An error about the pod or about `nc` itself means the test never ran.